**Passing the agent JWT to the Zoom Cobrowse portal**

Once an agent page holds its JSON Web Token, it still has to load Zoom's hosted portal and present that token. The Cobrowse SDK get-started guide in the Zoom plugin for Claude does both with one assignment to the iframe's `src`. The token travels in the query string as `access_token`, the host is `us01-zcb.zoom.us`, and the path is `/sdkapi/zcb/frame-templates/desk`.

```javascript
iframe.src = `https://us01-zcb.zoom.us/sdkapi/zcb/frame-templates/desk?access_token=${token}`;
```